An operations manager at a manufacturing company reconciles the same spreadsheets every morning and wonders whether people in jobs like hers are expected to start building their own fixes. Anthropic thinks so. In Trend 7 of its 2026 Agentic Coding Trends Report, titled "Non-technical use cases expand across organizations," Anthropic anticipates that one of the most significant trends of 2026 will be steady growth in agentic coding used by functional and business-process teams. Agentic coding here means having AI agents do coding work. The report expects those teams to use it for two purposes: creating their own solutions to problems they experience, and improving processes they use every day. Her morning reconciliation is a daily process of that kind. Anthropic describes the expected growth as steady.